**Reusing `state`: a common mistake in the Zoom plugin's OAuth skill**

Reusing `state` is one of the common mistakes listed by the OAuth skill in the Zoom plugin, a partner-built Claude plugin in Anthropic's knowledge-work-plugins GitHub repository. The `state` parameter is a random value that an app stores in the user's session before redirecting to Zoom and checks again in the callback. An app that verifies the value but leaves it in the session allows it to be reused. The skill's correction deletes it on a match, so each value works once:

```javascript
if (state === req.session.oauthState) {
  delete req.session.oauthState; // One-time use
}
```